Getting ahead of the plugins is the requirement when you mock Claude API calls in `pytest` with `respx` or `pytest-httpx`. The Anthropic Python SDK runs on `httpx2`, and these tools need `httpx2.alias_httpx()` to run before anything imports `httpx`. `conftest.py` misses that window, because the two plugins have already imported `httpx` by then. A small module of your own can hold the call:

```python
# use_httpx2.py
import httpx2

httpx2.alias_httpx()
```

The command form that loads it first is `python -m pytest -p <module>`:

```bash
python -m pytest -p use_httpx2
```